How much a negative decision from Anthropic's directory blocks depends on which kind of decision it is. If only one version of a plugin is stopped, the directory has issued a refusal. If the entire submission is halted until it is resubmitted, the decision is a rejection. The difference in scope doesn't change the right to contest it: in the developer portal at claude.ai/directory/manage, a developer can appeal a refusal or a rejection.